**Where does each piece go, and how long can the label be?**

Sofia, a technical writer at a nonprofit, wants to bundle her grant-report guidance and templates so Claude can pick them up. She has a folder of loose files and a three-paragraph summary she hoped to use as the title.

A Claude Skill gives that folder a defined shape. It is a directory organized around a `SKILL.md` file plus supporting files. The Skill's metadata, meaning its name and description, lives in the YAML frontmatter of `SKILL.md`, and that metadata is what Claude sees initially.

Two limits apply to the metadata: 64 characters for the name and 1024 characters for the description. Sofia therefore picks a short name, condenses her summary into a description of at most 1024 characters, puts the full guidance in the rest of `SKILL.md`, and keeps templates as supporting files.